**Q: Cloud task, Desktop task or `/loop` in Claude Code: which one when?**

Those are the three ways Claude Code schedules recurring or one-off work, and each fits a different need.

- **Cloud tasks** are for work that should run reliably without your machine.
- **Desktop tasks**, set up in the Claude Code Desktop app, are for work that needs access to local files and tools. Your machine has to be on.
- **`/loop`** is for quick polling during a session, and it requires that session to stay open.

For example, a weekly dependency check that must happen while your computer is off belongs in a cloud task, whereas a daily review of a folder on your own disk belongs in a Desktop task.